A portfolio manager reviewing a draft company page asks why the debt and cash figures sit in their own little table instead of in the three-year grid above. The layout follows the equity research template of the S&P Global plugin's tear-sheet skill in the `anthropics/financial-services` repository. Capital structure is shown only for the most recent fiscal year, and the skill says not to append those rows to the 3-year Financial Summary, because blank cells in prior-year columns look like missing data.

Instead, it is a separate 2-column sub-table (Metric | Value) placed directly below the Financial Summary, with no extra spacing between them:

```
| Metric | FY[latest] |
|---|---|
| Total Debt | $XXM |
| Cash & Equivalents | $XXM |
| Net Debt | $XXM |
```

This matches the capital structure format used in the skill's Corp Dev and IB/M&A tear sheets.